# Troubleshooting Claude tool use

**The agent picks the wrong tool, or ignores one it was given.**
Inspect the `description` field of each tool first. Claude reads it to decide whether to make a call, and vague wording is the number one cause of misfiring agents. Two weather tools are easy to tell apart when one says "Get today's current weather for a city." and the other says "Get the weather forecast for the next few days for a city."

**Claude asked for a tool, but nothing ran.**
A tool is a function that the developer defines and exposes to Claude. Claude chooses when to call it, but execution belongs to the developer's code. In a hand-written loop on the Claude API, a response with `stop_reason: "tool_use"` means the application must now run the named function and reply with a user message containing a `tool_result` block. That block's `tool_use_id` is the id of the `tool_use` block that made the request.

**The final answer is missing when using the tool runner.**
The tool runner, in beta in the Claude SDKs, manages the exchange of tool calls and results internally. In TypeScript, the finished reply comes from awaiting the object that `client.beta.messages.toolRunner` returns:

```typescript
const finalMessage = await runner;
for (const block of finalMessage.content) {
  if (block.type === "text") console.log(block.text);
}
```

Here `runner` is that object. The awaited value is the last assistant message, delivered once the tool calls and results have all settled.

**Tool calls arrive in a different pattern between runs.**
Given `get_weather` and `get_forecast` and a question about today and the coming days, `claude-sonnet-5` calls both, sometimes within one turn and sometimes one after the other. A manual loop handles both cases by processing every `tool_use` block in `response.content`.